Lucía is writing help text for a scheduling tool that customers will add to Zoom. She wants to describe what a new customer sees the first time and what happens out of sight afterwards.

The initial install of a Zoom App uses Web OAuth, as the architecture reference in the partner-built Zoom plugin, in Anthropic's knowledge-work-plugins repository, describes. The user clicks "Add" in the Marketplace, and the browser opens the Zoom OAuth page:

```
https://zoom.us/oauth/authorize?client_id=...&code_challenge=...
```

The user clicks "Allow". Zoom then redirects to the app's redirect URI with `?code=...` attached. The app's backend exchanges that code, together with the `code_verifier`, for an access token. Lucía's help text can tell customers about two clicks, "Add" and "Allow", while the exchange for the access token happens on the app's server.